An escape-room design tool has a "send brief" button that posts the designer's comment together with the target result for the puzzle set. It fails with a 400 when the agent is waiting for the tool's backend to answer its calls.

The rule comes from Claude Managed Agents (beta, header `managed-agents-2026-04-01`). While a session with async tools is at `requires_action`, a request that carries a `user.message` event can't also carry `user.define_outcome` or `user.interrupt`. Either pairing is rejected with status 400.

Each companion event has its own fix. For `user.define_outcome`, which is what the brief button sends, answer the calls first and define the outcome afterward. For `user.interrupt`, which a future cancel button would need, put the event in a request of its own, apart from the message.